**`ws` input of the `Monitor` tool (Python Agent SDK)**

`ws` makes the `Monitor` tool in the Claude Agent SDK for Python open a WebSocket and deliver one event to Claude for each text frame. The value is a dict with a `url` string and `protocols`, which is a list of strings or None. This source requires Claude Code v2.1.195 or later. Because `Monitor` takes exactly one source, `ws` cannot be combined with the `command` input.

```python
{
    "ws": {"url": "wss://example.com/events", "protocols": None},
    "description": "Watch event stream",
}
```